# Code review: reading Plugin installation settings in Python

This Python function calls List Plugin Installation Settings in the Claude API's Plugins API over HTTP. That API is for Claude Enterprise organizations, excluding those with HIPAA readiness enabled, and is not offered to Claude Platform (Claude Console) organizations.

```python
KNOWN = {"required", "auto_install", "available", "not_available"}

def org_preference(url, headers):
    data = requests.get(url, headers=headers).json()["data"]
    org = [s for s in data if s["target"]["type"] == "organization"][0]
    assert org["installation_preference"] in KNOWN
    return org["installation_preference"]
```

**It reads one page of a mixed list.** The list holds each RBAC Group's setting alongside the organization-wide one, and `limit` defaults to 20 (range 1 to 100). The wanted entry may sit on a later page. Passing `target_type=organization` returns only the organization-wide setting; `rbac_group` would return only group settings.

**The `[0]` index can fail.** A Plugin that inherits its marketplace's default has no organization-wide entry in the list.

**The assertion is too strict.** Those four are the values the API names, but a value it does not yet name is returned as stored.

```python
import requests

def list_settings(url, headers, target_type):
    params = {"limit": 100, "target_type": target_type}
    while True:
        resp = requests.get(url, headers=headers, params=params)
        resp.raise_for_status()
        body = resp.json()
        yield from body["data"]
        if body["next_page"] is None:
            return
        params["page"] = body["next_page"]

def org_preference(url, headers):
    for s in list_settings(url, headers, "organization"):
        return s["installation_preference"]
    return None  # inherits the marketplace's default
```

Here `url` is `https://api.anthropic.com/v1/organizations/plugins/{plugin_id}/installation_settings`. The loop feeds `next_page`, a string or null, into the `page` parameter, whose maximum length is 2048.